**Worked example: testing citations with pre-fetched search results in Python**

A developer wants to see how citations look before building a retrieval tool. The Claude Messages API allows `search_result` blocks, which hold citable content with a source and a title, as top-level content in a user message. That route suits tests with known content, along with results fetched in advance and jobs that process several results at once.

This request uses the Anthropic Python SDK and `claude-opus-5-6`:

```python
from anthropic import Anthropic

client = Anthropic()

response = client.messages.create(
    model="claude-opus-5-6",
    max_tokens=1024,
    messages=[
        {
            "role": "user",
            "content": [
                {
                    "type": "search_result",
                    "source": "https://docs.company.com/overview",
                    "title": "Product Overview",
                    "content": [
                        {
                            "type": "text",
                            "text": "Acme Dashboard is a monitoring tool for distributed systems.",
                        }
                    ],
                    "citations": {"enabled": True},
                },
                {"type": "text", "text": "What does Acme Dashboard do?"},
            ],
        }
    ],
)

print(response)
```

The search result and the question share one content array, which user messages permit for any block type. The role matters: moving the search result into an assistant message would get it rejected, because these blocks are valid only in user messages and the tool results within them.

Suppose the developer next adds a pricing page as a second search result. It needs `"citations": {"enabled": True}` as well, since a request whose search results differ in their citation setting ends in an error. To compare against uncited output, the developer disables citations on both blocks together.

That comparison stops being available once the web search tool is enabled in the same request. With web search on, all `search_result` blocks must have citations enabled.